**Q: I just turned on sandboxing in Claude Code. What does it actually restrict?**

Bash sandboxing applies to the shell commands that Claude runs. While it is on, those commands execute inside a sandbox that sets two kinds of limits. The first is on writing: a command can only write to certain places. The second is on the network: a command can only reach certain websites or servers, which Claude Code calls hosts.

This explains many sandbox failures. An error such as `Read-only file system` when writing a file points to the write limit, while `CONNECT tunnel failed, response 403` points to the host limit. Commands that match a pattern in the `sandbox.excludedCommands` setting are the exception, since they can run unsandboxed with your own access to files and hosts.